Hundreds of plugins are on offer in a spreadsheet copilot's marketplace, and a typical user enables two. When someone turns on a currency converter mid-chat, the code pushes it into the tool list as an ordinary tool, and reasoning from Claude Fable 5.2 is dropped.

That append trips preserved thinking, the Claude API check that binds each `thinking` block to the `system` prompt, `tools` and prior messages. A regular, non-deferred tool must never be appended mid-conversation.

For a large catalogue the model will mostly never use, leave tools out of `tools` until they are available. On the turn one is enabled, append it with `defer_loading: true` and announce it with a `tool_addition` block in an appended `role: "system"` message that follows a user message (beta `mid-conversation-tool-changes-2026-07-01`). The same steps cover a late MCP server or a permission granted mid-session.